**The `wait` answer as the place for reply instructions (async tools, Claude Messages API)**

With async tools, whose results are sent after an initial `running` result, the answer to Claude's `wait` call carries Anthropic's recommended text asking Claude to respond to a new user message. A user's message can also arrive while Claude, for example `claude-opus-5-6`, is calling other tools. No wait answer exists at that moment, the text has nowhere to go, and Claude's reply often doesn't reach the application. If the message can wait, keep it until Claude calls only `wait` or ends its turn.